**How Claude Code reports an overlong prompt**

A prompt that is too long counts as a request error in Claude Code, and the wording varies. Some variants mention compaction: `Prompt is too long · automatic compaction failed:`, `Prompt is too long · compacted`, `Compacted, but the messages alone are still` and `Compacted, but nothing more can be compacted`. Another refers to the provider, beginning `Prompt is too long · the provider said:`. The two basic forms are `Input is too long for requested model` and plain `Prompt is too long`.